**Is an eval health checklist only for reviewing evals that already exist? I'm writing a new one for my Claude app from scratch.**

No, it serves both situations. An eval health checklist is a list of checks on whether an eval is sound, and it has two jobs. When you are writing a new eval for a Claude API application, every item is a construction requirement: the runner, the grader and the case set you produce should satisfy it by default, not after someone flags a problem. When you are handed an existing eval, the same list becomes a verification pass that you run before building anything on top of it. In your case, use it as the specification while you write.